**`event.stop_reason.type` in the final line**

`event.stop_reason.type` holds the reason that a session went idle, and the Python program from the Claude Managed Agents (beta) async tools tutorial prints it as its last line:

```python
case "session.status_idle":
    if event.stop_reason.type != "requires_action":
        print(f"Session idle: {event.stop_reason.type}")
        break
```

Any value other than `end_turn` in that line tells you the session idled for a different stop reason. `requires_action` never appears there: it means a call waits on the client, so the program goes on reading the stream.